Each extra API call slows down the label-printing agent at a cheese importer's warehouse. The developer notices turns in which Claude does nothing except ask to see the screen, following a group of clicks and keystrokes that ended without a look.

With the computer use tool (`computer_toolset_20260801`) on the Claude API, several actions returned in one response form a batch. When a batch doesn't end with `screenshot`, the application can capture the screen itself and attach it as an extra `image` block on the batch's last result:

```json
{
  "type": "tool_result",
  "tool_use_id": "toolu_01Ppr3sZ3TnE9m6VUu4RyH2K",
  "toolset_name": "computer",
  "content": [
    { "type": "text", "text": "OK" },
    {
      "type": "image",
      "source": {
        "type": "base64",
        "media_type": "image/png",
        "data": "iVBORw0KGgo..."
      }
    }
  ]
}
```

Claude then always receives the current state of the screen, which saves a round trip compared with waiting for Claude to request it.